Anthropic's guide "The AI Investment Firm" names four main use cases for Claude in front-office quantitative research. The first is exploring and backtesting signals in the firm's data and tools. The second is replicating papers on internal data. The third is running the research loop with agents, and the fourth is querying an analyst assistant in plain English.